`using Anthropic;`, `using Anthropic.Helpers;` and `using Anthropic.Models.Messages;` open the Claude API C# SDK example for streaming with an aggregator, an object that collects events and returns the final message. The code below those directives works with types such as `MessageCreateParams`, `UserMessageParam`, `MessageContentAggregator`, `RawMessageStreamEvent` and `Message`.

```csharp
using Anthropic;
using Anthropic.Helpers;
using Anthropic.Models.Messages;

var aggregator = new MessageContentAggregator();
```